A quality engineer is writing up a nonconformance, but this week's joined plant workbook arrived without any stock data. He asks whether he can conclude that no suspect parts are on the shelves.

He cannot. Under the consolidated dataset contract of the claude-for-manufacturing plugin in anthropics/claude-plugins-official, a skill that finds a tab absent entirely reports on what does exist, names the missing entity and never treats it as empty.

The `inventory` tab has its own rule. Without it, the `ncr-writeup` skill cannot place parts from the dataset. It asks location by location, or it reads the ERP (NetSuite or Infor M3) or an inventory export. Each answer is recorded as unverified until it is confirmed. The absence of the tab is never taken to mean zero on hand, so the engineer's write-up shows unverified locations instead of an empty count.